A freelancer maintains a small music school's website, which is plain HTML with no build step. She has added the video library with a script tag, but the sample code she knows begins with an `import` line, and she needs to know what name to use instead.

The Zoom plugin in the anthropics/knowledge-work-plugins repository covers this in its session join pattern example. When the Zoom Video SDK for web is loaded through a script tag, which the example calls the CDN version, it is exported as `WebVideoSDK.default`. The page assigns that export to `ZoomVideo` and then creates the client:

```html
<script src="js/zoom-video-sdk.min.js"></script>
<script>
  // CDN exports as WebVideoSDK.default
  const ZoomVideo = WebVideoSDK.default;
  const client = ZoomVideo.createClient();
</script>
```

From that point, `ZoomVideo.createClient()` reads the same as in code that imports `ZoomVideo` from `@zoom/videosdk`.